Windsor.ai for Shopping Feeds, according to its listing in the Claude marketplace, shows which products are disapproved or demoted and why. The listing says the plugin also gives product status by country and destination. For advertising, it reports spend, revenue and ROAS (return on ad spend) per product in Google Shopping and Performance Max, Microsoft Shopping and Meta catalog ads, and it places these figures next to free listing clicks.